You've accepted the terms for zero data retention (ZDR) on Amazon Bedrock and marked your eligible customers, yet the AWS account can't opt in. Marking customers doesn't unlock the opt-in, since that is a different step from the one now pending. A delay of a few minutes after acceptance is possible, while anything past an hour warrants a message to your Anthropic account team. The thing you're waiting for is Anthropic's approval, which concerns the AWS account and not the customers.